`http://169.254.169.254/metadata/identity/oauth2/token` is the token address of the Azure Instance Metadata Service (IMDS). Once a managed identity is attached to a VM or VM Scale Set, a workload there requests its Microsoft Entra JWT from this address and later exchanges it with Anthropic for Claude API access. The request needs the header `Metadata: true` and `api-version=2018-02-01`. IMDS is not reachable from App Service, Functions or Container Apps.

```text
URL:         http://169.254.169.254/metadata/identity/oauth2/token
Header:      Metadata: true
API version: api-version=2018-02-01
```